Curiosity gets the better of an engineer working on a Claude-powered plant-care advisor. The score on his held-back cases lags, and he figures a quick look at those transcripts would show what to fix.

That look would cost him the result. Eval hill-climbing (repeatedly changing a Claude app and re-running a fixed eval) divides the cases into two splits. Train transcripts are the ones the analyzer, the step that studies failures, gets to read. The held-out test set supplies the headline score and stays closed. This wall is the only guard against mistaking an overfit gain for a real one, so the credibility of the final number depends on it.

In practice he leaves test transcripts unopened, keeps test-case content from shaping any proposed change, finds his next hypothesis in the train failures, and reports the test score at baseline against the test score of the winning round.